**Q: What do I actually say to Claude to get the little context blurb for a chunk?**

The Claude Cookbook contextual retrieval guide (September 13, 2024) uses two Python templates for Contextual Embeddings, the technique of embedding each chunk together with a short description of its place in the document:

```python
DOCUMENT_CONTEXT_PROMPT = """
<document>
{doc_content}
</document>
"""

CHUNK_CONTEXT_PROMPT = """
Here is the chunk we want to situate within the whole document
<chunk>
{chunk_content}
</chunk>
Please give a short succinct context to situate this chunk within the overall document for the purposes of improving search retrieval of the chunk.
Answer only with the succinct context and nothing else.
"""
```

The full document goes first, inside `<document>` tags. The chunk follows inside `<chunk>` tags, and the closing instruction states the purpose (better search retrieval) and asks for the context with no other text.